A manager making the internal case for keeping or widening a Claude Code rollout needs numbers, including how many tokens were used and roughly what they cost for each Claude model. Per-model token usage and estimated costs, in a form that can be exported into executive dashboards or management reports, are available from the Claude Code Analytics API, an endpoint of Anthropic's Admin API.